A recipe app for iPhone and Apple Watch already uses Apple's on-device model to suggest ingredient swaps. The developer wants Claude for full weekly meal plans, but dreads maintaining a second networking layer with different calling code next to the existing one.

Anthropic's Swift package, released in beta on June 9, 2026, addresses this. It adds Claude as a server-side `LanguageModel` in Apple's Foundation Models framework. The app calls Claude through the same `LanguageModelSession` API that it uses for Apple's on-device model, so both features share one calling pattern.

Server-side means that Claude runs remotely, unlike the model on the device. The supported systems are iOS 27, macOS 27, visionOS 27, and watchOS 27 (beta). The developer adds the package and routes meal planning to Claude through `LanguageModelSession`, while ingredient swaps stay on the on-device model.